**Code review: upgrading a Python service's code execution tool**

The pull request updates a Python service that asks Claude, through the Messages API, to build data files with the code execution tool, Anthropic's sandbox for running code.

```diff
- tools=[{"type": "code_execution_20250522", "name": "code_execution"}],
+ tools=[{"type": "code_execution_20250825", "name": "code_execution"}],
```

**Comment 1, approved.** Swapping the tool type is the upgrade step for leaving the legacy version. Naming a later version than `code_execution_20250825` would be acceptable too.

**Comment 2, change requested.** The diff has no parser update. Our result handler matches `code_execution_result`, which is what `code_execution_20250522` returned. Current versions answer with `bash_code_execution_result` for Bash commands and `text_editor_code_execution_*_result` types for file operations. Please handle both kinds before merging.

**Comment 3, on downloading outputs.** Generated files that code execution creates in the Files API are fetched with `GET /v1/files/{file_id}/content`. In this Python service the method is `client.files.download()`, the same name TypeScript and Ruby use. Teammates porting the job should note the other spellings: `client.Files.Download()` in C# and Go, `client.files().download()` in Java and Rust, and `$client->files->download()` in PHP. For manual checks, run `ant files download` from the CLI.

**Comment 4, follow-up ticket.** The description assumes that generated files expire after 30 days. That limit describes container data. Files in the Files API remain until we delete them, so we need our own cleanup.

**Comment 5, answering the author's question.** Deploying to Claude Platform on AWS is fine. The tool is available on every model via the Messages API there, as it is on the Claude API, Claude Models on Google Cloud (Anthropic managed) and Microsoft Foundry (hosted on Anthropic).